**Q: How do I get into or out of auto mode in Claude Code?**

The control depends on where you run Claude Code. In the CLI, the command-line interface, press Shift+Tab to switch permission modes. In the desktop app, use the mode dropdown.

Auto mode is one of those permission modes: a classifier reviews each tool call so that you aren't prompted to approve it. Switching out of it is sometimes required. Data exfiltration, such as sending code or secrets somewhere external, is in a category the classifier is designed never to approve, so you would have to leave auto mode or run that command yourself.